"I only care about sign-offs on security settings, starting from October 20, oldest first," says a backend developer at a podcast hosting service. Her first attempt pulled activities of other types too and sorted them in her own code afterward.

The Compliance API Activity Feed on Claude Platform can do the narrowing on the server. Call `GET https://api.anthropic.com/v1/compliance/activities` and pass `activity_types[]=org_security_control_attestation_updated`, which limits the response to Security posture activities. Two more parameters cover her other wishes: `created_at.gte` sets the earliest `created_at` to read, and `order=asc` puts the oldest activities first.

```text
GET https://api.anthropic.com/v1/compliance/activities
  activity_types[]=org_security_control_attestation_updated
  created_at.gte=2026-10-20T00:00:00Z
  order=asc
```

The parameters go in the query string, URL-encoded. The request needs a Compliance Access Key with the `read:compliance_activities` or `read:org_audit` scope.